When a colleague can't read a Claude Code conversation you meant to give them, the trouble falls into one of three groups. Your organization may have switched sharing off, the server may have declined to share that one session, or a link you already sent may have stopped opening afterward. These are the failure modes of session sharing, the feature behind the **Share** button on cloud sessions and on Remote Control sessions, which continue a local session from another device.